**Q: My plan was to use our Admin API key to enable a federation rule on a workspace in the Claude API. That's what admin keys are for, right?**

Not for this endpoint. `POST /v1/organizations/federation_rules/{federation_rule_id}/workspaces`, the Claude API's beta Add Federation Rule Workspace endpoint, does not accept Admin API keys. It requires an OAuth access token carrying the `org:admin` scope, and there are two ways to get one. You can log in from the command line:

```bash
ant auth login --scope org:admin
```

Alternatively, the token can come from a workload identity federation rule. Whichever route you take, send the OAuth token as the Bearer value in the `Authorization` header of the request.